**Handoff checklist: is the cloud account link really finished?**

Use this list when you take over a link that a colleague started in Anthropic's Verification Portal, where an AWS account, a Google Cloud project, or an Azure subscription gets linked to an Anthropic organization. It assumes that the cloud admin has already run the setup that grants verification access. After someone clicks **I've granted access**, the portal saves the attempt only in the browser where it was made.

**In the portal**

- [ ] Someone clicked **Verify**, and the portal said that the account is linked.
- [ ] Any prompts that followed that message were completed.
- [ ] Someone clicked **Done**, the button that opens the account's page.
- [ ] The status on that page is **Linked**. Any other status, or an error, calls for the linked cloud accounts troubleshooting guidance.

**Follow-up, by reason for linking**

A **Linked** status can still leave one action open, and the action depends on why the account was linked.

- [ ] *The Cyber Verification Program:* If the account is an AWS account or a Google Cloud project, turn on program access for it. Linking and turning on program access are two separate steps.
- [ ] *Sending user profile IDs:* Tell your Anthropic account team exactly which accounts or projects were linked.

A note to the account team for the second case can be two sentences long:

> We linked our AWS account 111122223333 in the Verification Portal so that we can send user profile IDs. Its status shows as Linked.

If both reasons apply to the account, complete both follow-up items.